**Where does the 30-day figure for programmatic tool calling come from?**

*Programmatic tool calling, Claude API. Up to 30 days of retention. Why?*

Containers. Programmatic tool calling runs through `/v1/messages` with the `code_execution` tool and is built on code execution containers, whose data is retained for up to 30 days.

That storage makes the feature ineligible for zero data retention, both Legacy ZDR and Enterprise Frontier Safeguards ZDR (EFS ZDR, in beta), and ineligible for HIPAA readiness. A ZDR organization shouldn't expect the API to reject the request: whatever the feature handles falls outside the arrangement and follows the feature's own retention policy. An organization with HIPAA readiness enabled shouldn't send protected health information (PHI) through it or depend on the API to block it.